The Claude Enterprise security center, found under "Security posture" in Organization settings, is open to Owners and the Primary Owner. Users can also open it when their custom role includes Security posture access through role-based access control (RBAC). There is an exception: some organizations, including HIPAA-ready ones, can't give Security posture access through custom roles.